**Which client-level setting survives the PHP tool runner?**

Any workspace header configured once for a Claude API PHP SDK client has to survive two callers that bring their own headers. Both the tool runner and the Managed Agents methods supply their own `extraHeaders`, so whatever the client put in its `extraHeaders` gets replaced on those requests. A header added by a function that processes each outgoing request still reaches them. That function is a middleware, listed under the `'middleware'` key of `requestOptions:`, and it is where `anthropic-workspace-id` should be set when the API key isn't scoped to one workspace.